Overriding a dependency version in a Maven or Gradle config can make the Anthropic Java SDK throw an exception at runtime, if the override affects its JSON library and the SDK detects the resulting version as incompatible. The compatible range starts at 2.13.4 and includes higher versions, and the version the SDK depends on by default is 2.19.4. The library in question, used to serialize and deserialize JSON, is Jackson.